An operations manager at a translation bureau compares two Claude spending caps that both show $500.00 and tells her director that they are equal. One of them turns out to start over far more often than the other.

She needs the `period` field, which the Claude API's List Spend Limits endpoint (`GET /v1/organizations/spend_limits`) returns on every spend limit. It is the length of the window the limit resets over, and its value is `daily`, `weekly` or `monthly`. The `amount` caps spend within each period, so the two fields have to be read together:

```json
{
  "amount": "50000",
  "currency": "USD",
  "period": "daily"
}
```

This limit caps spend at $500.00 per day, while the same amount with `"period": "monthly"` caps it at $500.00 per month. The endpoint is in beta, and requests must send `spend-limit-reads-2026-09-26` in the `anthropic-beta` header.